An esports organiser's developer prefers spelling out every destination by name over flipping broad switches. Their bracket-building agent uses a match-results tool server and a few npm libraries, so they plan to list both hostnames and enable nothing else.

Half of that plan works in Claude Managed Agents. With `limited` networking (deny by default), naming each MCP server domain in `allowed_hosts` is a valid alternative to `allow_mcp_servers: true`. Package registries are different: `packages` requires `allow_package_managers: true`, and a registry entry in `allowed_hosts` does not substitute for it. Without the flag, the request fails with a 400.

```json
{
  "networking": {
    "type": "limited",
    "allow_package_managers": true,
    "allowed_hosts": ["results.example.com"]
  }
}
```

Should the agent declare another MCP server whose domain is missing from the list, session creation fails with a 400 naming the blocked hosts.